Retrying requests, cancelling them with a cancellation token, setting headers per resource, and downloading a file all became supported in the Anthropic C# SDK on 2025-11-18. Reading an HTTP response as a stream arrived that day as well, through a method named `HttpResponse.ReadAsStream`. The release that delivered these five capabilities was version 10.0.1.